**Why bother fetching inclusion proofs? The Activity Feed already tells me each event's slot in the log.**

The feed gives you a pointer, not a proof. `transparency_log_leaf_index` on an Access Transparency event says where to look in the transparency log (beta, Compliance API). Treat the event as committed only after you verify inclusion: call `GET /v1/compliance/transparency_log/inclusion?leaf_index={index}` and check the proof against the event bytes you fetched from the feed.

A `404` for an index read off a served event is transient. It means that the latest signed checkpoint does not cover that position yet, so retry after a short delay. Escalate when the index is present and its proof still cannot be fetched long after a covering checkpoint should have been published.